Months of uploaded sheet music sit behind a choir's rehearsal app, yet the developer's cleanup script sees only the latest few scores and never the ones from last spring. The list endpoint of the Claude Files API is paginated and orders files newest first, so a single call shows just the most recent uploads. In Python:

```python
client = anthropic.Anthropic()
files = client.files.list()
print(files)
```

Each request returns up to `limit` files. The default is 20, and the maximum is 1,000. To move further back, the script takes the `next_page` cursor from the response and passes it back as the `page` parameter, which fetches the following page. The SDK call above returns the first page, and the SDK provides auto-pagination helpers for walking through the rest. Older scores appear on later pages because of the newest-first order.